# Worked Example: A Revenue and EBITDA Update with deck-refresh

This example follows the deck-refresh skill (pitch-agent plugin, Anthropic's anthropics/financial-services repository) through one update of an existing deck, using the skill's illustrative figures.

**Input.** Claude is told to begin with `ask_user_question` to learn how the new numbers are arriving. Here the user pastes "revenue $485M → $512M, EBITDA $120M → $135M." A pasted mapping is the clearest case. An uploaded Excel file would require confirming which column is which before trusting it, and bare new values would require confirming the mapping before anything is touched.

**Plan.** After reading every slide, Claude lists each old value with its locations, its exact text and its replacement. The skill calls the update a destructive operation on a deck someone spent time on, so the whole list is shown, in scannable form, before any edit:

```
$485M → $512M (Revenue)
  Slide 3  — Title box: "Revenue grew to $485M"
  Slide 8  — Chart axis label: "485"
  Slide 15 — Footnote: "$485.0 million in FY24 revenue"

$120M → $135M (Adj. EBITDA)
  Slide 3  — Table cell
  Slide 11 — Body text: "$120M of Adj. EBITDA"

FLAGGED — possibly derived, not in your mapping:
  Slide 3  — "+15% YoY" (growth rate — stale if base year didn't change?)
  Slide 7  — "12% market share" (was this computed from $485M / market size?)
```

The FLAGGED block holds figures that may have been computed from a changed value. They are neither silently fixed nor silently left.

**Approval.** A further `ask_user_question` offers three options: proceed as shown, proceed but skip the flagged items, or revise the mapping first. Assume that the user skips the flagged items.

**Report.** Once the last edit is made, Claude states how many values were updated across how many slides, lists the changes, and names `+15% YoY` and `12% market share` as not changed. Every edited slide also gets a visual verification check for overflowing text boxes or pushed column widths.